**The recommendation under a side-by-side latency result**

The recommendation closes a side-by-side Claude API latency result, which sets the best configuration at today's cost beside the best within the cost limit. It picks one and names what would change that choice, and the user makes the decision. Two other statements go with it. If a single configuration is best on both counts, the result says so. If a latency target was given, each of the two results is marked as meeting that target or missing it.